An architecture practice has an obsolete floor plan attached to an active project in its Claude Enterprise organization. The developer wants that single file gone while the project carries on. The project belongs to the new projects experience (`is_coordinated` is `true`), and the only file ID he has was noted weeks ago.

The Compliance API's Delete file endpoint removes one attachment of such a project, and it needs the file's current ID. In these projects every save gives a file a new ID, so he should first look it up with List project attachments:

```bash
curl --fail-with-body -sS -G \
  "https://api.anthropic.com/v1/compliance/apps/projects/$PROJECT_ID/attachments" \
  -H "x-api-key: $ANTHROPIC_COMPLIANCE_ACCESS_KEY" \
  -H "anthropic-version: 2026-10-21"
```

If the practice must keep the plan, he exports it before deleting. Once Delete file succeeds, the Compliance API no longer returns the file, and the stored content is then erased.